**Finding out why a query loop ended**

Values such as `max_turns`, `blocking_limit`, `aborted_tools` or `completed`, among others, tell a caller of the Claude Agent SDK for TypeScript why its query loop stopped. They appear on result messages in a field that release 0.2.91 introduced, the same release that put `'auto'` into the public `PermissionMode` type. The field is optional and is called `terminal_reason`.